**Q: Our legal team lives in Google Drive and Microsoft 365. How does Claude get at those for regulatory work, and who decides what it can touch?**

In Claude Cowork, you add a connector for each tool you want Claude to use. A connector lets Claude work directly with one of your systems. For regulatory analysis, options include Google Drive, Microsoft 365 and CoCounsel Legal (Thomson Reuters). Since your team uses both Google Drive and Microsoft 365, you would connect each of them.

You decide what Claude can touch, because you control permissions and access. The CoCounsel Legal connector is worth knowing about for this work in particular: it grounds the applicability brief in authoritative content with citations you can verify.